**My installed Python SDK has no `sign_out` method for Claude Enterprise users. Am I stuck until I upgrade?**

No, you can call the endpoint over plain HTTP. Send `POST https://api.anthropic.com/v1/organizations/users/{user_id}/sign_out` using an Enterprise Admin API key with the `write:members` scope, along with the `anthropic-version` header and this beta header:

```
anthropic-beta: admin-user-sign-out-2026-10-08
```

This Admin API endpoint is in beta for Claude Enterprise organizations, and every request must carry that header. Leave it off and you get a 400 whose message names the value. SDK and `ant` CLI versions that include the endpoint send the header for you, so you set it by hand only for direct HTTP requests.